**An automatic reset after 5k+ tokens of tool results**

Tool results pile up as an agent classifies tickets, searches a knowledge base and drafts replies. In a Claude Cookbook workflow published November 24, 2025, the context reset by itself after several tickets had produced 5k+ tokens of such results, and the agent went on from a summary. That trigger level belonged to the demo, since the token threshold can be configured. The reset was performed by SDK-based automatic context compaction, enabled in the Anthropic Python SDK with `compaction_control`. Opus 4.6 has server-side compaction, which the tutorial recommended for that model.